A parser for Claude Messages API streams sees different delta types for different content. Text comes as `text_delta`, and tool input comes as `input_json_delta` fragments. Which names should the parser handle to follow Claude's thinking as it streams? There are two of them, and both belong to thinking output: `thinking_delta` and `signature_delta`.